The reason `tools_changed` points at the `tools` array of a Claude API request. Cache diagnostics, which compares consecutive requests to explain prompt cache misses, returns it when that array differs from the previous turn. Tools may have been added, removed or put in a different order, or the JSON of a tool's `input_schema` may have been serialized non-deterministically. To clear it, send an identical tool list on every turn, keep its order fixed, and serialize schemas deterministically, for example by sorting keys.